**Q: My manager wants hard numbers to show that our Claude-based feature works. Which metrics count, and how do I pick a target that isn't arbitrary?**

The evaluation answers in the Claude Cookbook guide "Retrieval augmented generation" (July 2, 2024) list several quantitative success metrics for a model: F1 score, accuracy, precision, recall, and improvement over a baseline. For the targets themselves, they name four things to draw on: industry benchmarks, prior experiments, AI research and expert knowledge. One generated answer in that run gave an F1 score of 0.85 as a sample target, but that figure was only an example. Derive your own threshold from those four inputs, and report the improvement over your baseline alongside it.